**Limits on a plugin swaying its own review**

The policy prompt, a strict check of the answer's shape, and human review are the limits on a plugin whose text tries to sway its policy verdict. Changing its own verdict is the most such text can do, because the reviewing model (`claude-opus-4-8` unless the `model` input says otherwise) is given no tools. This is the claim made in the isolation note of the README for `scan-plugins`, the Claude-based marketplace scanner in anthropics/claude-plugins-community.